Suppose your organization has grouped connectors and allowed domains into named sets of access in Claude Tag, called bundles, and you want Claude Code sessions on your self-hosted runners to use the ones that apply to them. The component that makes this possible is the self-hosted Agent Proxy, currently in public beta. You operate it yourself, in your own network, where it stands between the self-hosted environment's sessions and the services they send requests to. The bundles themselves are on claude.ai.